# How to block and later unblock a directory connector with Anthropic's Connector Request Blocks API

Anthropic's beta organization API lets an organization block a directory connector and lift that block later. The record of the block is called a Connector Request Block. These steps cover both directions and the partial failures that can occur.

**1. Set the block.** Send a POST with the connector's ID in the path. No member needs to have requested the connector first.

```
POST /v1/organizations/connector_request_blocks/{directory_connector_id}
```

**2. Handle `block_not_recorded` if it appears.** This error arrives with HTTP status 503 and a details object of type `BetaBlockNotRecordedErrorDetails`. It reports that the members waiting on the connector were denied, yet the Connector Request Block itself could not be recorded. Repeating the request finishes the work.

**3. Lift the block when members should be able to ask again.** The Delete Connector Request Block endpoint removes the organization's block for that one connector, which lets members request the connector once more.

```
DELETE /v1/organizations/connector_request_blocks/{directory_connector_id}
```

**4. Handle `block_not_removed` if it appears.** This is also a 503, and its details object is `BetaBlockNotRemovedErrorDetails`. Here the connector was enabled and the Connector Request was approved, but the connector's block could not be removed. Either of two actions completes the job: repeating the request, or deleting the block, which is what the DELETE call in step 3 does.

Both errors describe work that is partly done, so the follow-up action is what brings the block in line with the rest of the operation.